**Single agent or multi-agent for a new project: where does Anthropic say to begin?**

With whichever approach is simplest and still does the job. The closing advice in Anthropic's "Building multi-agent systems: When and how to use them" reads: "Start with the simplest approach that works, and add complexity only when evidence supports it." The article makes the case for beginning with a single agent, which is one LLM in one context window holding all the tools. Each extra agent, it notes, adds a potential point of failure, more prompts to maintain and another source of unexpected behavior. Anthropic also reports seeing teams spend months on elaborate multi-agent architectures, then find that better prompting of a single agent gave equivalent results.